A consultancy wants employees to bring over chats from the company's own Claude.ai workspace, but not from other accounts, and its administrator wants a record of each transfer.

In Claude Desktop on third-party (3P) deployments, she sets `allowedOrganizationUuids`, a string array inside `claudeAiImport`. Users then import by sign-in only, and only from Claude.ai organizations with those IDs.

```json
{
  "claudeAiImport": {
    "enabled": true,
    "allowedOrganizationUuids": ["<organization-id>"]
  },
  "otlpDesktopLogLevel": "info"
}
```

The list narrows `enabled` and turns nothing on by itself. It does not affect `automatic3pImport`, the one-time background copy of earlier third-party sessions. An empty or unreadable list allows no organization, so no import is offered, while a null or empty string counts as unset. Each import is reported to her OpenTelemetry collector with its organization's ID, which she receives with `otlpDesktopLogLevel` at `info`.